**Q: My Agent Skill produces decent first drafts, but Claude hands them over with mistakes still in them. Is there a standard fix?**

Yes: write a feedback loop into the Skill's instructions. A Skill is a set of instructions, centered on a `SKILL.md` file, that Claude loads when it becomes relevant. The common loop is "run validator → fix errors → repeat." You tell Claude to check its work with a validator, correct whatever the check turns up, and then run the check again. The validator can be a script that Claude runs or a reference document that Claude compares its draft against. Building this cycle into the Skill greatly improves output quality, and it catches errors early.